**Mods in Claude Code plugins**

A mod is a Claude Code plugin component that runs JavaScript inside Claude Code itself, with your permissions. If the mod starts processes, Claude Code runs those processes outside its sandbox. Mods belong to the category of plugin content that executes code on your machine, alongside hooks, monitors, and MCP and LSP servers, so decide whether you trust a mod before you install the plugin that carries it.